Looking up the `user_id` sent with a message under investigation in Enterprise Frontier Safeguards (beta) starts at the Safety Case file. Follow the message's `object_key` to a JSON object, then read `metadata` inside `request`. Next to it is `response`, also in Messages API format and sometimes `null`. Expect differences from the original exchange, because thinking blocks are gone, MCP server tokens are redacted, and placeholders can stand in for images or documents. This edited, readable copy of a single message is the Transcript.